**Q: I'm pretty new to XAF, and I'd love to recolor some fields and hide or disable others dynamically. Does the Dx Xaf plugin for Claude have something for that?**

It does. The relevant skill in Dx Xaf, the Claude marketplace plugin for DevExpress XAF (eXpressApp Framework), is devexpress-xaf-appearance. This skill covers the XAF Conditional Appearance module, which is used for dynamic UI styling. Its description names AppearanceAttribute, the attribute for controlling five things on UI elements: FontColor, BackColor, FontStyle, Enabled, and Visibility. Your recoloring maps to FontColor and BackColor, while disabling and hiding map to Enabled and Visibility. AppearanceItemType is also among the topics that the skill covers.